**How to update a Workspace on Google Cloud (Anthropic managed)**

1. Set `ANTHROPIC_GOOGLE_CLOUD_PROJECT` and `WORKSPACE_ID` in your shell.

2. Send the beta Update Workspace request. The bearer token comes from the gcloud command inside the `Authorization` header:

```bash
curl https://claude.googleapis.com/v1/projects/$ANTHROPIC_GOOGLE_CLOUD_PROJECT/locations/global/claudeOrganization/invoke/v1/organizations/workspaces/$WORKSPACE_ID \
    -H 'Content-Type: application/json' \
    -H 'anthropic-version: 2026-10-21' \
    -H "Authorization: Bearer $(gcloud auth application-default print-access-token)" \
    -d '{"name": "Workspace Name", "tags": {"env": "prod", "team": "platform"}}'
```

3. Confirm the result. On success, Update Workspace returns a `BetaWorkspace` object. Anthropic's example 200 response identifies the Workspace with a `wrkspc_`-prefixed `id` and `type: "workspace"`, and it includes `name`, `tags`, `display_color`, `external_key_id`, `user_profile_id`, `compartment_id`, the timestamps `created_at` and `archived_at`, and the objects `data_residency` and `inference_data_privacy`.

4. Look inside those two objects if you need the Workspace's data settings. The example shows them this way:

```json
"data_residency": {
  "allowed_inference_geos": "unrestricted",
  "default_inference_geo": "global",
  "workspace_geo": "us"
},
"inference_data_privacy": {
  "human_review": {"type": "disabled"},
  "safeguards_storage": {"type": "internal"},
  "transcripts_storage": {"type": "internal"}
}
```

All three members of `inference_data_privacy` are objects with a `type` field. Changing them requires the `efs-2026-10-01` value in the `anthropic-beta` header.

5. If the request is rejected with HTTP 400, read `error.details.error_code`. Apart from the codes that name storage, keys or user profiles, the endpoint's 400 codes are `access_transparency_required`, `approval_required`, `baa_confirmation_required`, `grant_required`, `human_review_not_available`, `organization_not_eligible` and `workspace_policy_violation`.